**Ending the `Two Claude Code config files exist` message**

The message reports that both `~/.claude/.config.json` and `~/.claude.json` exist, and it ends when one is gone. After identifying the file with your setup, and updating every host to the version the message names if several share the home directory, stop your Claude Code processes on every host. Move the unwanted file out of its folder; moving instead of deleting lets you put it back. Hold off starting Claude Code anywhere until no host still lists the moved file at its old path.